Procurement at a wedding-venue chain sends its standard vendor spreadsheet to the developer of an event-planning chatbot. Two columns ask, for each API feature in use, about zero data retention and HIPAA status. The developer needs entries for the part that automatically shortens couples' months-long planning chats.

That part is threshold compaction, a beta feature of the Claude Messages API that summarizes older context at a token threshold. Its two entries differ. Under zero data retention (ZDR), the answer is eligible, with the qualification that restrictions apply to Covered Models. Under HIPAA, the answer is not eligible.

The developer should copy the Covered Models caveat into the cell instead of writing a bare yes, and should not infer HIPAA eligibility from ZDR eligibility. The row describes requests that carry the `compact-2026-01-12` beta header and a `compact_20260112` edit.